An agency builds chatbots for restaurant chains on Claude Platform on AWS. A developer needs a fresh space for a new client, wants to fix the misspelled name of another, and wants to retire one from a finished project.

These spaces are workspaces, the region-bound units that inference and resource requests target, and all three tasks (create, rename, archive) have three routes:

- The **Workspaces** page in the AWS Console.
- The workspace endpoints of the Admin API, which suit a scripted client onboarding.
- The **Workspaces** page in the Claude Console, after signing in with the Admin role.

If he is signed in to the Claude Console under its other role, Developer, he needs Admin to make these changes there. For a one-time rename either console is enough, while his onboarding script calls the Admin API.